With only an afternoon to produce graphics for the front of a report on a subscription software company, an associate asks which pictures the opening page needs. The chart list in Anthropic's initiating-coverage report template, from the equity-research plugin in the anthropics/financial-services repository, names three under "Page 1 - Executive Summary (3 charts)".

The first is a revenue or ARR growth trajectory, drawn as a line chart with both historical and projected figures. The second is a key metrics dashboard, built as a multi-panel chart. The third offers a choice between market positioning and margin progression, so the associate makes one or the other. These three are numbers 1 to 3 in the list that runs through the whole report. The template treats page 1 as its most important page, and its charts need figure numbers and source lines.